**Q: If I leave out the path when mounting a GitHub repository, where does it end up in the sandbox? I'm writing Go, in case the field name differs.**

It lands at `/workspace/<repo-name>`. On a `github_repository` resource in Claude Managed Agents (beta), the mount path is optional, and that location is the default. A repository at `https://github.com/org/repo` would therefore appear at `/workspace/repo` without any setting on your part.

The field name does vary by SDK language. In Go and C# it is `MountPath`, in Java and PHP it is `mountPath`, and the Python SDK uses `mount_path`. Set it only when you want the repository mounted somewhere other than the default.